# How the MCP tunnels quickstart routes a request

MCP tunnels on Claude Platform, currently in research preview, let Claude call a private MCP server while nothing listens on a public port. The local Docker Compose quickstart does this with three services, all marked `restart: unless-stopped`. Two of them, `mcp-proxy` and `cloudflared`, form the tunnel stack. The third, `hello-mcp`, is a sample MCP server that runs beside them.

The proxy reads a short YAML file kept on the host at `config/mcp-proxy.yaml`. The quickstart generates it with a shell heredoc so that the tunnel's domain, held in `TUNNEL_DOMAIN`, is filled in:

```bash
cat > config/mcp-proxy.yaml <<EOF
listen_addr: ":8080"
tunnel_domain: ${TUNNEL_DOMAIN}
tls:
  cert_file: /data/tls.crt
  key_file: /data/tls.key
routes:
  echo: http://hello-mcp:9000
EOF
```

`listen_addr` puts the proxy on port 8080, and the `tls` block points to the server certificate and its key. The `routes` map links a subdomain to a server. Here the key `echo` is the subdomain and the value is port 9000 of the `hello-mcp` container, so Claude reaches the sample server at `https://echo.<your-tunnel-domain>/mcp`.

The `cloudflared` service is configured to match that port. It uses the `cloudflare/cloudflared` image pinned by digest and runs `tunnel --no-autoupdate run --url http://localhost:8080`. It sets `network_mode: "service:mcp-proxy"`, and it lists `TUNNEL_TOKEN` under `environment` with no value, which passes the token through from the shell. The token comes from the tunnel's **Connection** section in the Claude Console, as does the domain.